`content_block_start` is the stream event that announces a call to the tool search tool in a streamed Claude API response. Its block has the type `server_tool_use`, an ID that begins with `srvtoolu_`, and a name such as `tool_search_tool_regex`. The pattern comes afterward in `content_block_delta` events, inside the `partial_json` string of an `input_json_delta`:

```sse
event: content_block_start
data: {"type": "content_block_start", "index": 1, "content_block": {"type": "server_tool_use", "id": "srvtoolu_xyz789", "name": "tool_search_tool_regex"}}

event: content_block_delta
data: {"type": "content_block_delta", "index": 1, "delta": {"type": "input_json_delta", "partial_json": "{\"pattern\":\"weather\"}"}}
```